**Questions about using a Claude account as a login for other apps**

*What is the feature for?*
It lets you sign up for and sign in to third-party apps with your Claude account, so there is one fewer login to keep track of. It is in beta, and not every app supports it.

*Must I already have a Claude account?*
An account is required, but you can create one when you're asked to log in.

*Will my Claude plan cover what I do in the app?*
No. The sign-in only confirms who you are. The app can't use your plan, use Claude for you, or charge you through Claude. Any fees come as a separate bill from the app.

*How can an administrator pay for an app's Claude usage?*
That is linked billing, a separate feature that pays for the usage from a Claude Console organization. Signing in with Claude doesn't do this.

*If I log out of Claude, am I out of the app too?*
No. Log out inside the app.

*Does disconnecting the app from Claude close my account there?*
It doesn't. Disconnecting stops Claude from using the app, but it doesn't delete your app account or unlink the app (unlinking is what stops the app from checking your Claude details again). Deleting the app account depends on the app, so contact its team; doing so leaves your Claude account untouched.

*What happens to these apps if I delete my Claude account?*
Your accounts with them stay open, and you shouldn't count on Anthropic to notify them. You may also be left with no way to log in, so add another login such as a password in each app first. A replacement Claude account has a new ID, and an app may regard it as a new user.